**Q: A colleague told me schema-constrained responses from Claude are still a beta thing and only on Anthropic's own API. We reach Claude through cloud providers. Are we out of luck?**

Your colleague is mistaken on both points. Structured outputs, the feature that makes Claude's response follow a JSON schema sent with the request, have stable status, and that status extends beyond the Claude API. The feature is stable on each of these platforms:

- Claude API
- Amazon Bedrock
- Amazon Bedrock (bedrock-runtime)
- Claude Platform on AWS
- Claude Models on Google Cloud (Anthropic managed)
- Claude Models on Google Cloud (Google managed)
- Microsoft Foundry

Both Google Cloud variants are covered, whether Anthropic or Google manages the offering. You also need a model that supports the feature, such as `claude-opus-5-6`.